Which Claude models qualify, and how does a project enroll? A developer at a code-review tooling company asks both questions after deciding to keep encrypted copies of prompts and responses in Cloud Storage buckets on Google Cloud's Agent Platform.

For Enterprise Frontier Safeguards (EFS), which is in beta, the supported models and enrollment steps are in Google's EFS documentation: https://docs.cloud.google.com/gemini-enterprise-agent-platform/models/partner-models/claude/enterprise-frontier-safeguards.

The route depends on who EFS is for. If the company is setting it up for its own use, Google's page covers models and enrollment, and the Anthropic account team provides access and the setup guide. If the company instead wants to offer EFS to its own customers, such as the engineering teams that subscribe to its review tool, it follows the separate Google Cloud setup steps for platforms.